`["code_execution_20260120"]` is the default `allowed_callers` value for the Claude API web search tool on `web_search_20260209` and later. It means Claude calls the search from code execution through dynamic filtering, where code filters results before they reach the context window. The value `["direct"]` means Claude calls web search itself, without that filtering. All versions of the tool accept `allowed_callers`. Models that don't support programmatic tool calling require `["direct"]`, and without it the API returns a 400 error saying to set it.

```json
{"type": "web_search_20260318", "name": "web_search", "allowed_callers": ["direct"]}
```